# Troubleshooting Claude Science auto-review

Auto-review in Claude Science is the automatic check that follows an analysis in which Claude ran code.

**No review started.**
Confirm first that the feature is on, because it is off by default. Turn on **Auto-review** at claude.ai/science, or use **Reviewer settings**, the icon next to **Review** in the chat's activity panel. On a Team or Enterprise plan, an Owner must have allowed it beforehand.

Next, consider where you're working. Auto-review works on a computer, at claude.ai or in the Claude desktop app. Cowork and scheduled tasks don't run it, and some chats don't support it. Frequency caps also apply: at most one automatic review per message you send, and up to 20 per chat in 24 hours.

To get a check anyway, select **Review** in the activity panel or ask Claude to check its work. The Reviewer remains available on demand when auto-review is off.

**The review found problems, but nothing was fixed.**
A likely cause is a message sent while the review was still running. In that case Claude doesn't fix what it finds. Look at the line under Claude's answer, which shows the review's progress and how it ended, and select **Fix all** on the latest review's line to have Claude fix those findings.

**An error got past the review.**
The review can miss things. It doesn't check outside sources, it can't always open files on your own compute (your computer or a machine you connected), and it may cover only part of a very long analysis.